While drawing a network diagram for his team, a site reliability engineer named Kwame reaches the box for their tunnel's gateway. He can't say how Anthropic decides that the gateway's server certificate is trustworthy, and he needs a label for that arrow.

The answer lies in the CA certificate, meaning the public certificate of a certificate authority, that his team registers on the tunnel through the Tunnels API of the Claude API. When Anthropic terminates the inner TLS session, it verifies the gateway's server certificate against that registered CA. Kwame's team should therefore register the CA that the gateway's server certificate verifies against.

Registration is a `POST` to `/v1/tunnels/{tunnel_id}/certificates` with the CA in the `ca_certificate_pem` body field. The Tunnels API is in research preview, requires the header `anthropic-beta: mcp-tunnels-2026-06-22`, and may change without a deprecation period.